A startup founder who wants to test an idea quickly is wondering how competitive Anthropic's in-person building events are, and what a participant gets to work with. One past event gives concrete numbers. On June 13, 2026, Anthropic held its Claude Opus 4.8 Build Day hackathon in San Francisco, a 12-hour event for founders and builders working with the Claude Opus 4.8 model. More than 1,500 people applied, and 310 took part, many of them traveling from around the world. Each participant received $500 in credits and had one day to turn an idea into a working demo. The founder can therefore see that applications ran far ahead of places, and that the format set a fixed budget and a single day for shipping something that runs.